**Worked Example: A Second Claude Community Ambassador in One City**

Consider a hypothetical organizer who runs a local builders' meetup and wants to join Anthropic's Claude Community Ambassadors program, in which members lead the Claude community in their city. She has three questions.

*Her city already has an Ambassador. Can she still apply?* She can. Multiple Ambassadors can operate in the same city. Her location and background don't rule her out either, because the program is global and accepts people of any background from anywhere in the world. Anthropic states that it actively prioritizes geographic diversity.

*She is also an ambassador for another company. Is that a problem?* It depends on the company's core business. Anthropic asks that its Ambassadors not hold an ambassador role with a company whose core business competes with Anthropic's. She isn't sure whether this company counts, so she does what Anthropic advises for uncertain cases and mentions it in her application. Anthropic will then follow up.

*If accepted, how would her group's views reach Anthropic?* Two channels are open to her. As an Ambassador she would have access to pre-release features and Builders Council sessions, and she would bring her community's perspective to Anthropic's product teams to influence what gets built. She would also belong to a private Slack with the Anthropic team and fellow Ambassadors, where she could report what is working in her city and help shape how the program itself grows.